Meeting-minutes software at a property-management firm calls Claude Opus 5 through two platforms. One service sends `claude-opus-5` to the Claude API and another sends `anthropic.claude-opus-5` to Amazon Bedrock. The developer on call wonders whether names like these always point at one fixed version of a model or can shift over time, and she has started guessing from the shape of each string.

Both strings are model IDs, the names by which a platform identifies Claude Opus 5, and the `bedrock-runtime` route on Amazon Bedrock has a third, `global.anthropic.claude-opus-5`. Her question about fixed versions belongs to the Claude Platform page "Model IDs and versioning", at https://platform.claude.com/docs/en/about-claude/models/model-ids-and-versions. It explains how model IDs, aliases and pinned snapshots work. Reading it gives her the actual rules for those three kinds of name, which she can then apply to the strings in her two services.